**Q: I want one useful log line each time my TypeScript service finishes sending a file to Claude. What information does the upload give me to put in it?**

The object that `client.files.upload` returns in the Claude Files API has three fields suited to that. `id` is the file's ID, `size_bytes` is its size in bytes, and `expires_at` tells you when it expires.

```typescript
const uploaded = await client.files.upload({
  file: await toFile(fs.createReadStream("report.pdf"), undefined, {
    type: "application/pdf",
  }),
});
console.log(`${uploaded.id}, ${uploaded.size_bytes} bytes, expires ${uploaded.expires_at}`);
```

Keep `uploaded.id` somewhere besides the log, because it is the value you pass later as `file_id` in a message. With `client.files` and no beta header (SDK 0.119.0 or later), `expires_at` is `null` for a file with no expiry.